**Making or removing many Zoom Contact Center queues at once**

When several queues need to be created from a template, the Zoom Contact Center API takes a POST to `/contact_center/queues/batch`. Deleting queues as a batch uses the DELETE method on the identical path. To see which queue templates exist, call GET `/contact_center/queue_templates`; to retrieve just one, call GET `/contact_center/queue_templates/{queueTemplateId}`, whose operation ID is `getQueueTemplate`. The two bulk operations carry the IDs `Batchcreatequeueswithatemplate` and `Batchdeletequeues`.